**Q: My students are first-years who have barely touched an AI tool. They get overwhelmed easily, so I'm wondering how to order my AI Fluency Framework lessons. Any advice?**

Use the linear approach from Claude Academy's course on teaching AI Fluency. It takes the framework's four competencies one step at a time: Delegation first, then Description, then Discernment, and Diligence last. Of the course's four teaching approaches, linear works best for beginners who need structure and who build skills sequentially, which matches your group. The non-linear and two-loops approaches, which reflect real-world complexity, and the focused approach, which goes deep into one competency, benefit more experienced students. Check that your available class time and learning goals fit the choice as well.